# Decision Guide: Logos and Instruction Boxes in a Pitch Deck Template

The pitch-deck skill, part of the Pitch Agent plugin in Anthropic's anthropics/financial-services repository on GitHub, directs Claude in filling investment banking PowerPoint templates. These questions cover the logo and the template's placeholder boxes.

**Do the task materials include a logo file?**
If they do, Claude uses that file. If they do not, Claude flags the gap to the user with this text:

```
[LOGO NOT PROVIDED - please supply company logo]
```

**Where does the logo go?**
The typical position is top-right. Its size stays consistent from slide to slide, and it must not overlap any content.

**Does a slide still show a colored instruction box?**
An instruction box is a template placeholder with a colored background and guidance text describing what belongs there. The skill's Final Quality Checklist allows none in the finished deck, so each one is reformatted or removed.

**Has data been typed into a placeholder box that was left in place?**
That also fails the checklist, which rules out placeholder boxes retained with data dumped inside. The fix is to delete the colored box and create new, properly formatted content.

**Does the result follow the template?**
The checklist's Template Compliance part settles this. It confirms that colors and fonts match the template's style, that the logo is both present and correctly positioned, and that production formatting is applied. Production formatting means dark text on a light background for main content, in contrast to the light text on colored backgrounds that placeholders use.